# Payer and host: two roles in one request

A Claude API request billed through Linked billing involves two organizations with separate roles. Linked billing is a beta feature of Claude Platform OAuth. The *payer* is the customer's Claude organization, which is charged. The *host* is the app operator's organization, where the request actually runs. Most settings follow from asking which role they belong to.

| Setting | Owner | Effect on a customer-billed request |
| --- | --- | --- |
| Rate limits, usage tier, model access, service tier | Operator | Applies |
| Data retention, encryption keys | Operator | Applies |
| Monthly spend cap of the usage tier | Operator | Applies |
| Spend limits set for the organization and workspaces | Operator | Doesn't apply |
| Spend cap for the app | Customer | Applies |
| Organization's monthly spend limit | Customer | Applies |
| ZDR, BAA, CMEK, IP allowlist | Customer | Doesn't apply |

The customer's spending controls follow the charge, but its data protections stay behind. Zero data retention (ZDR), a business associate agreement (BAA), customer-managed encryption keys (CMEK), and an IP allowlist on the customer's organization have no effect on this traffic. An operator must not offer Linked billing to a customer that needs HIPAA, FERPA, or customer-managed encryption key coverage for the usage.

The tier's monthly spend cap is the row that behaves asymmetrically. Usage billed to customers adds nothing toward it. Yet when the operator's organization reaches the cap, the Claude API refuses everything that the organization sends, including requests that a customer would have paid for, with `enforced_spend_limit_reached`.